A travel-booking assistant sends the same tool descriptions with every message, and its developer wants to stop having them reprocessed on each turn. Prompt caching in the Claude API fits this need. One marker, called a cache breakpoint, covers the whole list: put `"cache_control": {"type": "ephemeral"}` on the last tool in the `tools` array, next to `name`, `description` and `input_schema`. Everything from the first tool through the marked one is cached as a prefix.

```json
{
  "tools": [
    {
      "name": "get_weather",
      "description": "Get the current weather in a given location",
      "input_schema": {
        "type": "object",
        "properties": { "location": { "type": "string" } },
        "required": ["location"]
      }
    },
    {
      "name": "get_time",
      "description": "Get the current time in a given time zone",
      "input_schema": {
        "type": "object",
        "properties": { "timezone": { "type": "string" } },
        "required": ["timezone"]
      },
      "cache_control": { "type": "ephemeral" }
    }
  ]
}
```

Here the single marker on `get_time` caches both definitions, including `get_weather`, which carries no marker.